Three services at a veterinary clinic network connect to PostgreSQL by a fixed database name, and the engineer rolling back self-hosted Claude Managed Agents dreads editing every connection string to point at the freshly loaded copy. No edits are needed. The restore procedure loads the backup into a second database named `<database>_restored`, and then swaps the two by renaming them.

In the swap, the restored copy takes the name that the current database had, so existing connection settings keep working unchanged. The current database is not deleted. It stays on disk under its old name with `_upgraded` appended, which is why the restore needs disk space for two databases. For a database called `cma_server`, the result is a live `cma_server` holding the backup's contents and a `cma_server_upgraded` holding what was there before.